Some applications need two assurances from the Claude API at once: that Claude calls a tool, and that the call's inputs conform to the tool's schema. Two settings provide this on models that accept forced tool use, such as Claude Opus 5. Put `strict: true` on your tool definitions, a feature called strict tool use, and set `tool_choice` to `{"type": "any"}`, which obliges Claude to pick and call a tool.